The Saily MCP server exposes six tools to AI agents working with Saily, an eSIM store that sells mobile data plans for travel. Saily's Claude marketplace listing names them in this order:

```
browse_plans
complete_order
create_checkout
get_payment_providers
get_payment_status
purchase
```

The server as a whole lets agents search plans, create checkout sessions, and complete purchases on behalf of users buying eSIMs.